To tell the Claude API which dream should be hidden from the default list, a client places that dream's ID in the URL path, between `/v1/dreams/` and `/archive`. IDs of dreams, the asynchronous memory-reorganizing jobs of the research-preview Dreams API, are strings that start with `drm_`. In the route `POST /v1/dreams/{dream_id}/archive`, this slot is the path parameter named `dream_id`, and the Archive a Dream endpoint has no other path parameter.